A network administrator at an architecture firm needs documents from Microsoft 365 to pass through the company firewall when staff use Claude, and the rules she wrote earlier came from an older export. The firm runs Claude Desktop on third-party (3P), in which Claude runs through a provider the organization chooses, and it uses the Microsoft 365 connector; connectors let Claude work in other apps. Since the week of December 7–11, 2026, the firewall allowlist in the Setup window includes the hosts that the Microsoft 365 connector gets file content from. To let those files through, she takes two steps: she exports the allowlist again, then adds the new entries to the firm's firewall or proxy rules.